Some features of a chart should match from one figure to the next, and others depend on the data. Anthropic's claude-tag-data-viz plugin divides the work along that line in its graphing skill. Decisions about the chart itself are left to Claude, which is told to write the plotting code and apply its own judgement to the data at hand. The shared elements, namely the type styling, colors derived from the background, the frame for titles and captions, and the packaging of HTML that opens offline, come from the skill's kit, chartkit.